The tool runner in the Claude SDKs does not treat a failure inside a tool as an SDK failure. It sends the failure to the model as an `is_error` tool result. The CLAUDE.md file of anthropics/anthropic-sdk-typescript lists this under streaming and tools, among the rules the SDKs share. In the TypeScript SDK, `toolRunner()` is a hand-written method in `src/resources/beta/messages/messages.ts`.